400 Bad Request, which the Claude API labels `invalid_request_error`, is addressed by validating the request structure before sending it. Three checks apply: `model` is a valid model ID, `max_tokens` is a positive integer, and the `messages` array is non-empty. Because a 400 is not retryable, the request itself has to be corrected when one of these conditions fails.